`ZoomVideoSDKDelegate not found` is an Android compile error that can occur in a Zoom Video SDK Flutter app. The build fails in generated plugin registration because `us.zoom.sdk.ZoomVideoSDKDelegate` is missing. According to the Flutter troubleshooting guide in the Zoom plugin for Claude, the fix is to add the Zoom Video SDK Android dependencies in the host app module, meaning `android/app/build.gradle.kts` or the Gradle Groovy equivalent. This applies even when the app uses a local plugin path dependency.